It is report-card week, and a third-grade teacher wants help wording comments. Her spreadsheet holds student names next to grades. She signed up for Claude for Teachers on her own with her school email, and nobody at her school has told her whether named student records may go into it.

She should leave the identifiable information out. Claude for Teachers does offer a FERPA-configured setting for processing student data, but Anthropic is not the party that decides whether identifiable student information may be used there, or how. The policies of her school or district settle that question.

For a teacher on an individual account, the rule is specific: without authorization from the school or district to make that decision, identifiable student information does not belong in Claude for Teachers.